Lucía supports several StoreConnect shops for different clients. At the start of a session she wants to be certain which shop she is connected to, in which environment and as whom, before she touches anything.

The `/sc-auth` command in the StoreConnect Agent Skills plugin for Claude does this:

```
/sc-auth
```

It signs in to one store and confirms three things: the store, the environment and the signed-in identity. Those are the details Lucía wanted settled. The command is scoped to a single store, so it answers for the shop she is about to work on. Broader guidance lives elsewhere in the plugin. For platform and tool-selection rules, the command's description says to load the `storeconnect-platform` skill.